Players of a chess-coaching app can flip a toggle mid-lesson that moves the chat to a different Claude model. After each flip, the developer sees `model_binding_mismatch` entries in Claude API responses and wonders whether they signal a fault or add to the bill.

They do neither. With preserved thinking, each `thinking` block carries a `signature` that records the model that produced it. On replay, the API first runs the model check, which asks whether the current model reads blocks from that producer. Only then does it run the prefix check, which asks whether the conversation before the block is unchanged. `model_binding_mismatch` comes from the model check. These entries are expected after a model switch and are unbilled.

The toggle can stay. The `model` field is not part of the conversation record, so a switch by itself never fails the prefix check.